**Why moving a federation issuer to a shared platform can be rejected**

A single live rule that would leave tenant identity unconstrained is enough to stop a Claude API organization from repointing its federation issuer (a trusted external OIDC identity provider) at a well-known shared platform. The rejection lasts as long as such a rule is live under that issuer. The check is triggered by changing the issuer's URL, the value matched against a JWT's `iss` claim, which is done through the `issuer_url` parameter of the beta Update Federation Issuer endpoint.